**Q: Can an automated scan alone cause Anthropic to preserve our content outside our CMEK key, or does a person have to sign off?**

Outside of CSAM screening, a person has to decide. Preserving records outside your customer-managed encryption key (CMEK) requires a human reviewer's explicit decision, and the preservation follows Anthropic's retention policy for commercial data. CSAM screening is the exception to that statement. Preserved records are held under Anthropic-managed encryption, and preservation is limited to three narrow cases: legal retention requirements, exigent risk of serious harm, and violations of Section D.4 of Anthropic's Commercial Terms of Service or equivalent terms in another applicable agreement with Anthropic.